Nine areas under `Anthropic.Models.Beta` account for nearly all the single-member enums dropped in Claude API C# SDK v13 (API version `2026-10-21`): `Vaults`, `UserProfiles`, `Sessions`, `MemoryStores`, `Environments`, `Dreams`, `Deployments`, `DeploymentRuns`, and `Agents`. The affected property is typically `Type`. If that enum was the only required property of a class, nothing remains to pass, and the constructor is called with no arguments. The always-allow policy is an example:

```csharp
new BetaManagedAgentsAlwaysAllowPolicy();
```